**Retiring a broad GitHub token on a live session**

A session may have been created with a GitHub token that grants more access than the work calls for. Replacing it with a fine-grained token of minimal permissions takes two Python calls against the running Claude Managed Agents session, a beta feature. Find the repository's resource ID first, then hand over the replacement token:

```python
listed = client.beta.sessions.resources.list(session.id)
repo_resource_id = listed.data[0].id
print(repo_resource_id)  # "sesrsc_01ABC..."

client.beta.sessions.resources.update(
    repo_resource_id,
    session_id=session.id,
    authorization_token="ghp_your_new_github_token",
)
```

The method that performs the rotation is `client.beta.sessions.resources.update`.